**`anthropic-version` header on List Spend Limit Increase Requests**

`anthropic-version` is a request header accepted by the Claude API endpoint `GET /v1/organizations/spend_limit_increase_requests`. Its type is string, and on this endpoint it is optional. The reference example call sets it to `2026-10-21`, sending it next to the `Authorization` header that carries the API key:

```bash
curl https://api.anthropic.com/v1/organizations/spend_limit_increase_requests \
    -H 'anthropic-version: 2026-10-21' \
    -H "Authorization: Bearer $ANTHROPIC_API_KEY"
```